An engineering manager, Gabriel, is sketching a page on which his team could review a code change. He is unsure where to put the author's details, the changed code and the collected feedback.

The diff review template of the playground skill, from the playground plugin in the GitHub repository anthropics/claude-plugins-official, gives a layout with three areas. A commit header shows the hash, the message and the author/date. Beside it sits the diff content: files with their hunks (the blocks of changed lines), line numbers and +/- indicators. A prompt output panel is fixed at the bottom-right. That panel shows all comments formatted for the prompt and carries a "Copy All" button.

Following this arrangement, Gabriel's reviewers see which commit they are reading next to the code itself, and they take the formatted comments from the panel with that one button.